`com.anthropic.core.JsonMissing` lets code using the Anthropic Java SDK drop a required body parameter or property on purpose. Passing `JsonMissing.of()` to the builder method omits that field:

```java
MessageCreateParams params = MessageCreateParams.builder()
    .maxTokens(1024L)
    .model(Model.CLAUDE_OPUS_5_6)
    .messages(JsonMissing.of())
    .build();
```

This illustrative request has no `messages`, so `create()` receives an error from the Claude API. Only some required parameters can be skipped like this. For a Messages request, both `create()` and `createStreaming()` throw an exception without `model` or `maxTokens`, and `createStreaming()` additionally throws without `messages`.